An Owner takes part whenever "Revoke an unused certificate" is run for a certificate authority (CA) that appears under **Certificates** on a Claude Enterprise MCP tunnel's page and that nobody can account for. The procedure begins by ruling out an old CA that some install still serves. If the CA is still unexplained after that check, the organization must also follow the response for a compromised MCP tunnel. This holds even if the Owner revoked the CA.